**Briefing: the Basic Money plugin in the Claude marketplace**

Basic Money is a plugin listed in the Claude marketplace, at claude.com/marketplace/plugins/basic-money. Its listing sums up the plugin's job in one line: "Bank, card and brokerage statements to spreadsheets, each one checked to add up."

That line has three parts, covering what goes in, what comes out and what check is applied.

- **Input.** The plugin works from financial statements of three named kinds, which are bank statements, card statements and brokerage statements.
- **Output.** Those statements are turned into spreadsheets.
- **Check.** According to the listing, each one is checked to add up. The wording applies the check to each one, and the claim is the listing's own description of the plugin.

Two further details on the listing concern where Basic Money comes from. The maker is credited as system operator, in the line "Made by system operator." The listing also carries the label "Anthropic verified." These are separate pieces of information: system operator is the name given as the plugin's maker, while "Anthropic verified" is a mark shown on the plugin's marketplace entry.